**`--permission-mode auto` with `claude -p`**

Passing `--permission-mode auto` turns on Claude Code's auto mode, which lets commands run without you approving each one, for a run started with `-p`:

```bash
claude -p "prompt" --permission-mode auto
```

In such a non-interactive run, a block from the classifier denies that one action, and Claude carries on. Repeated blocks don't pause the run as they would in a terminal. Read up on how the thresholds apply to non-interactive runs before you rely on this setup.